**Suppose we turn off our customer-managed key for a week and then turn it back on. Does Claude pick up exactly where it left off, with everything frozen in between?**

Not quite. Re-enabling a disabled customer-managed encryption key (CMEK), or restoring Anthropic's access to it, brings back access to the data that the key protects. Two limits apply.

First, requests that failed while the key was disabled aren't retried, so you have to send them again if you still want them. Second, disabling the key doesn't pause retention periods. The retention clock keeps running through your week of downtime, so disabling is no way to freeze data in place.